Users of the Zoom plugin's React `LiveTranscription` component are offered a way to turn captions on only when captions are off. The component tracks this in `isEnabled`, which is updated with the boolean payload of the Zoom Video SDK for Web `caption-enable` event. As long as that state is false, the panel header renders a control whose click handler calls `await transcriptionClient.startLiveTranscription()`. The control is a button labeled "Enable Captions".

```typescript
{!isEnabled && (
  <button onClick={startTranscription}>
    Enable Captions
  </button>
)}
```